**What's the Python call for a recurring Managed Agents job?**

*I have an agent and an environment created with the Python SDK. How do I make Claude Managed Agents run a compliance scan every week?*

Create a scheduled deployment with `client.beta.deployments.create`. Each firing of its cron schedule creates a session and starts it with `initial_events`:

```python
deployment = client.beta.deployments.create(
    name="Weekly compliance scan",
    agent=agent.id,
    environment_id=environment.id,
    async_tools={"type": "enabled"},
    initial_events=[
        {
            "type": "user.message",
            "content": [{"type": "text", "text": "Run the weekly compliance scan."}],
        },
    ],
    schedule={
        "type": "cron",
        "expression": "0 20 * * 5",
        "timezone": "America/New_York",
    },
)
```

This one targets Fridays at 8 PM New York time. The feature is in beta, and the SDK adds the `managed-agents-2026-04-01` header automatically for this call.